An ecommerce team that wants Claude to work with its own store's session, error, and conversion data can find a plugin for that purpose in the Claude plugin marketplace. The connection to the data is direct and runs through Noibu. This ecommerce-focused plugin is listed under the name Noibu.